An inline marketplace in Claude Code is an `extraKnownMarketplaces` entry with a `settings` source. This `settings.json` declares the marketplace `team-tools` with one plugin, `code-formatter`, which references a GitHub repository. The `name` value repeats the marketplace key, and the plugin is still enabled separately in `enabledPlugins`.

```json
{
  "extraKnownMarketplaces": {
    "team-tools": {
      "source": {
        "source": "settings",
        "name": "team-tools",
        "plugins": [
          {
            "name": "code-formatter",
            "source": {
              "source": "github",
              "repo": "acme-corp/code-formatter"
            }
          }
        ]
      }
    }
  }
}
```